**How many feature controllers does the Zoom Windows Meeting SDK have?**

The architecture guide in the Zoom plugin, part of Anthropic's knowledge-work-plugins repository, puts the count at 35+ feature controllers, all accessed through `IMeetingService`, the meeting service object. A controller here is the object that operates one meeting feature, such as audio, chat or screen sharing. The guide heads its list of getter methods "35 controllers as of SDK v6.7.2", so the figure is tied to that SDK version. That list names 34 getters, and its 35th entry reads "And more in future versions...", a note that further controllers will come.